**I named a Claude Code session while working in another git worktree. Can I get back to it by name from my main checkout?**

Yes. Name lookups in Claude Code cover the current repository together with all of its worktrees. Both forms look for a session whose name matches exactly, and they resume it directly even when that session belongs to a different worktree from the one you are in. From your shell, run:

```bash
claude --resume auth-refactor
```

From inside an active session, type:

```text
/resume auth-refactor
```

The scope for names is the repository and its worktrees. Lookup by session ID reaches further: `claude --resume <session-id>` also searches every other project on the machine. The direct resume depends on an exact match, and an ambiguous name is handled differently.